# Glossary: what a call returns in the Anthropic TypeScript SDK

**`APIPromise`.** This is the promise that most methods of the Anthropic TypeScript SDK (`@anthropic-ai/sdk`) hand back, `client.messages.create()` among them. Two methods can be chained onto it when code needs HTTP-level details such as headers or `statusText`.

**`Response`.** The raw object produced by `fetch()`. Either `.asResponse()` or `.withResponse()` exposes it. If the Claude API replies with an error status, neither one resolves: each throws an `APIError`.

**`.asResponse()`.** It resolves as soon as the headers of a successful response are in. The body stays unread, which leaves room for custom parsing or streaming logic.

**`.withResponse()`.** It resolves with the raw `Response` and the parsed `data` together, after reading and parsing the body. Two cases differ: with `stream: true` or a file download, `data` is the stream or `Response`, still unread.

**Page.** One portion of the results of a list method, since list methods in the Claude API are paginated. Awaiting the call yields a single page. Its items are in `data`, `hasNextPage()` reports whether another page exists, and `getNextPage()` retrieves it.

```typescript
let page = await client.messages.batches.list({ limit: 20 });
console.log(page.data);
if (page.hasNextPage()) {
  page = await page.getNextPage();
}
```

**Auto-pagination.** Iterating over a list call with `for await ... of`, with no `await` on the call itself, walks through items on every page. The SDK fetches additional pages when the loop needs them.

```typescript
const all = [];
for await (const messageBatch of client.messages.batches.list({ limit: 20 })) {
  all.push(messageBatch);
}
```